# Support ticket: "More rows and different numbers than last week"

**Product:** Claude Enterprise Analytics API. **Reported:** November 25, 2026.

**Customer:** We reran a report for November 21. Get Chat Project Usage lists projects that weren't there before, a connector field went from `null` to 14, and one user's chat `message_count` depends on how we query. Is our client broken?

**Support:** All three observations match fixes announced on November 23, 2026.

*Extra projects.* Get Chat Project Usage had omitted some messages in project chats. Messages sent after a chat moves into a Cowork cloud session are one example. The fix scheduled for November 24 was to count most of them for data from November 20, 2026 (UTC) onward. That can raise `message_count`, `distinct_conversation_count`, and `distinct_user_count`, and add projects to the results.

*The former `null`.* In Get Connector Usage, `individual_auth_distinct_user_count` and `managed_auth_distinct_user_count` had skipped connector users in chats that the session counting change reached. For most organizations, most such users were included from November 19, 2026 (UTC) data onward, so values can rise or replace `null`.

*The query-dependent count.* List User Activity changes with the project fix when you filter by `project_id`. Unfiltered, some of those messages fall under `chat_cowork_unified_metrics.sessions.message_count`, so the filtered chat `message_count` can be the higher one. The filter can also produce a higher `distinct_conversation_count`, a later `last_activity_date`, and additional users.

**Customer:** Will October change too?

**Support:** No. Neither fix recounts days before its start date.